A portfolio manager, Grace, receives event lists from several analysts, each in a different layout. She wants one format that shows at a glance what is happening, how much it matters and which way the team is leaning.

The calendar view of the catalyst-calendar skill, from the equity-research plugin in Anthropic's anthropics/financial-services repository, gives that format as a seven-column table:

```
| Date | Event | Company/Sector | Type | Impact (H/M/L) | Our Positioning | Notes |
|---|---|---|---|---|---|---|
| | | | Earnings/Corp/Industry/Macro | | Long/Short/Neutral | |
```

Type takes one of four values: Earnings, Corp, Industry or Macro. Impact is rated H, M or L. Our Positioning records the team's stance as Long, Short or Neutral. Date, Event, Company/Sector and Notes complete the row, so Grace can read an event's importance next to the team's stance.